One step in leaving the Claude API's OpenTelemetry beta happens in the observability platform and concerns compaction. Queries that looked at `anthropic.compaction` spans to learn a compaction's model, or its token usage, need a new target one step down the trace. Rewrite them to read those values from the spans found under the compaction span, which are named `anthropic.model_request`.